**We're pointing Claude Cowork's OpenTelemetry export at our observability stack. That's only usage and performance metrics, with no actual prompts, correct?**

That's not correct for Cowork. Its OpenTelemetry export, which sends operational telemetry such as usage patterns and performance to your stack, includes prompt content by default. If your policy requires keeping prompts out, filter them in your collector. You may be thinking of Claude Code, whose telemetry is operational data by default, with prompt logging as an opt-in that your engineering team can turn on. Even though Cowork's export carries prompts, treat telemetry as a view of how things are running. In a Claude Enterprise deployment, the Compliance API is the record to rely on for content.